**Practice exam: time limits and versions in Claude's code execution tool**

Background: programmatic tool calling means that code running in the code execution sandbox calls other tools from the same Claude API request. Python code in this mode runs in units called cells.

**Question 1.** A team wants programmatic tool calling and REPL state persistence. What is the earliest tool version that offers them?

*Answer.* `code_execution_20260120`. Later versions include both as well. Claude Haiku 4.5 is the exception: it accepts the newer types, but neither feature is available there and the tool behaves as `code_execution_20250825` does.

**Question 2.** How long may one Python cell run in programmatic tool calling, and what comes back if it runs longer?

*Answer.* The limit is 90 seconds of wall-clock time. An overrun yields a normal code execution result, with a `return_code` other than zero and a `detection_timeout` status message in the output.

**Question 3.** Does changing from `code_execution_20260120` to `code_execution_20260521` give a different runtime?

*Answer.* No. Both use the same runtime. What changes is the tool description, which in `code_execution_20260521` states the 90-second cell limit so that Claude can budget long-running cells.

**Question 4.** A response carries the error code `execution_time_exceeded`. Is this the cell limit from Question 2?

*Answer.* It is not. The API sends that code when a whole tool call outlasts the maximum execution time. The cell limit applies to a single Python cell and surfaces as `detection_timeout` inside an ordinary result.